**Q: The same few tools get looked up through `tool_search` over and over in my Claude app. Any way to cut down on that?**

Cache them. The Claude Cookbook recipe "Tool search with embeddings" (November 24, 2025) suggests caching frequently used tool definitions to reduce repeated searches. It is one of the recipe's next steps for extending its client-side Python implementation, in which Claude calls a `tool_search` tool and your code returns matching tools found with semantic embeddings.

The recipe has a second, separate caching suggestion that addresses a different cost. Caching embeddings to disk avoids recomputing them on every session and reduces startup time. Caching frequently used tool definitions is the one aimed at repeated searches.